# Migration plan: replacing hand-written Admin API requests with the Python SDK

Suppose a Python service manages an Anthropic organization through its own HTTP wrapper around `https://api.anthropic.com/v1/organizations/*`, the address of the Admin API. The team wants to delete the wrapper. Four steps show how much of it can go.

**Step 1: check the release.** The Admin API is in every Anthropic SDK released from August 26, 2026 on, under `client.beta.organization`. Shell jobs can use `ant beta:organization` in the `ant` CLI.

**Step 2: set aside the legacy reports.** Two calls have no SDK counterpart:

```
GET /v1/organizations/usage_report/messages
GET /v1/organizations/cost_report
```

Both are legacy but still supported. A team that keeps them keeps raw HTTP for them. The SDK route to usage and cost data is a different API, the Usage and Cost Analytics API, at `client.beta.organization.analytics.usage` and `client.beta.organization.analytics.cost`.

**Step 3: name things carefully in the new code.** Two separate APIs sit behind the `.analytics` accessor. The Usage and Cost Analytics API serves Console and Claude Enterprise organizations alike. The Claude Enterprise Analytics API is for Claude Enterprise organizations. A helper called `analytics` hides that difference, so label which API each function calls.

**Step 4: update tests that assert on headers.** The wrapper may have sent its API key like this:

```
x-api-key: sk-ant-admin...
```

The API accepts that form, and it accepts an API key in `authorization: Bearer` too. SDK and CLI releases that send API version `2026-10-21` choose the bearer form for keys, so a test that expects `x-api-key` from such a release has to change. An `org:admin` OAuth token goes in `authorization: Bearer`.